**I want to support Client ID Metadata Documents for Claude custom connectors. Do I have to write and host the document describing Claude myself?**

No, hosting it isn't your job. A Client ID Metadata Document (CIMD) is one of the ways Claude identifies itself as an OAuth client, and when a customer adds your remote MCP server to Claude as a custom connector, the document Claude uses is one that Anthropic hosts. Your part is on the authorization server, which has to support CIMD. Keep in mind that Claude normally uses CIMD only when your authorization server metadata advertises both of the values it looks for, and otherwise it falls back to Dynamic Client Registration.